Priya leads a small engineering team, and one of her developers has found a configuration example on GitHub that he wants to copy into the team's daily workflow. Before she agrees, she wants to know whether anyone stands behind the example and whether she could get help if it stopped working.

The example comes from anthropics/claude-code-playground, and that repository's security policy, the file SECURITY.md, answers her directly. It states that the repository contains sample code, demos and configuration examples that are provided as-is, without support. It also says that the repository is not an official Anthropic product.

The README agrees: entries come with no guarantee that they still work, and examples may break as Claude Code, the Claude API and the models change. If Priya's team adopts the example, it does so without support from Anthropic.